**The MCP reference servers and where other servers are found**

The Model Context Protocol (MCP) relies on servers to give Large Language Models (LLMs) secure access to tools and data sources. A small official set of these, called the reference servers, exists to demonstrate core MCP features and to show how the SDKs are used.

Seven reference servers are current. Their source code is kept in the `modelcontextprotocol/servers` repository on GitHub, each in its own directory under `src/`:

| Server | Directory |
|---|---|
| Everything | `src/everything` |
| Fetch | `src/fetch` |
| Filesystem | `src/filesystem` |
| Git | `src/git` |
| Memory | `src/memory` |
| Sequential Thinking | `src/sequentialthinking` |
| Time | `src/time` |

Six of the seven each cover one kind of task, such as file operations or timezone conversion. Everything is described differently: it is a reference and test server, and it includes prompts, resources and tools together in one implementation.

Two other collections sit beside the current set, and they should not be confused with it. The first is the `modelcontextprotocol/servers-archived` repository on GitHub, which holds additional example servers that are no longer actively maintained. Those archived servers are offered for historical reference only. The second is the MCP Registry at registry.modelcontextprotocol.io, which lists servers that companies and community members have published.

A developer who wants to study official example code therefore opens `modelcontextprotocol/servers`. Someone looking for a server from a company or a community author goes to the MCP Registry. The archive serves a reader who wants to see an example that has left active maintenance.